`supplier-quote-request` is the skill that emits records under the supplier-bid contract of the claude-for-manufacturing plugin. It does so twice: at step 11, when a returned bid is ingested, and at step 13, when the buyer states a decision. The same skill consumes the records at step 12, the comparison. A second consumer, `quote-build`, reads them at the cost buildup, where the awarded bid becomes a sourced outside-processing line. The contract serves chain 5 and any sourcing event that a quote started.